**Legacy (disabled)** is a **Claude Tag version** value that keeps Claude Tag from responding in a Slack workspace's group DMs (direct messages among several people). The effect is the same whether the value is set on the workspace's own page or inherited from the **Slack** page. To have Claude answer, open the workspace's page under **Claude's access > Channels** and choose **New** on its **Advanced** tab.